**Decision guide: getting a result out of a stream in the Claude Java SDK**

Streaming from the Claude API gives Java code a series of events. Which SDK piece turns them into something usable depends on what the application calls and what it needs back.

**You call `client.messages()` and want the finished message.** Choose `MessageAccumulator`. Fed with the events, it produces the content, tool calls, stop reason and usage, which removes any reason to concatenate deltas (the incremental pieces of content) by hand.

**You call `client.beta().messages()`.** The beta client has its own counterpart, `BetaMessageAccumulator`. Pick it in place of `MessageAccumulator` whenever the stream comes from the beta path.

**You use structured output and want a Java object.** Structured output means the response follows a defined shape that maps to a class. Pass that class when reading the result: `accumulator.message(BookList.class)` returns the typed message, where `BookList` is the target class.

**You want streaming while the SDK executes your tools.** Use the tool runner, the SDK component that runs tools on your behalf. Its `toolRunner.streaming()` method yields a separate `StreamResponse` for each turn, and tool execution continues as it streams.

| Situation | What to use |
|---|---|
| Stream from `client.messages()` | `MessageAccumulator` |
| Stream from `client.beta().messages()` | `BetaMessageAccumulator` |
| Typed structured output | `accumulator.message(BookList.class)` |
| Streaming with tools run for you | `toolRunner.streaming()` |